"Which end do I put the purification handle on?" asks a protein engineer ordering his first constructs of a designed binder. He may also add a larger partner later so the molecule lasts longer in circulation.

The Binder Gauntlet skill (anthropics/life-sciences) gives Claude one rule for both cases. For His/Strep tags, Fc, albumin-binding domains or PEG, Claude is told to recommend the terminus that is exposed and ≥ 15–20 Å from the interface with the target. It reaches that recommendation from the relative solvent-accessible surface area of the first and last 3 residues and their minimum distance to any target atom in the complex model.

Some designs have no terminus that meets both conditions. The skill tells Claude to say so plainly in that case, because it changes how the protein can be made and how its half-life can be extended.